The block types in `lesson.json`, the lesson content file of Anthropic's `k12-lesson-plan-creation` skill, form a content inventory rather than a layout. Each one states what a piece of content is. An `answer_box` means room to write, and a `callout` marks a task, a note, a support or the standard. A `fill_table` is a grid that students fill in, `cards` are parallel items, `group` keeps blocks together, and `page_break` starts a new page. The skill tells Claude to pick a block by what the content is, not by how it should look.